**Files-only Inference hooks setup here. Test connection keeps reporting Timeout. Which timeout is it using?**

It uses **Prompt verdict timeout (ms)**. In Inference hooks (Claude Enterprise only), that value does more than govern live prompt checks. **Test connection**, which sends a synthetic prompt to your AI security server, uses it, and so do the recovery checks that run after the circuit breaker trips. For that reason you can change the value even while **Check prompts and tool calls** is off.

File checks, which are in beta, have a separate timeout, **File verdict timeout (ms)**. To give the test more time, change the prompt timeout, which accepts 1 to 10,000ms, and click **Save changes**.